Settings stored on a Grid are values that an owner saved on a Slack Enterprise Grid itself (the group of workspaces under one company). In the Claude Tag API, a beta for Claude Enterprise organizations, a channel stored under the Grid's ID inherits them. The source reported for such a setting, which tells where the value comes from, names a `slack_workspace`. Get Slack Workspace nevertheless returns `404` for that source's ID, so claude.ai is the place to look for those settings.